**Worked Example: Matching Outreach Tasks to Meerko Components**

Suppose a founder has added Meerko, an outbound email plugin from the Claude marketplace, and has four tasks. Each one corresponds to a component described in the plugin's listing, and all four components use the Meerko MCP (Model Context Protocol) server.

**Task 1: "I have a website but no list of prospects."** The matching component is first-customers. Working from the founder's website, it finds 10 companies that could buy from the founder and says who to talk to at each.

**Task 2: "I need emails that sound like me."** This calls for write-sequence. The listing describes it as drafting a 3-step email sequence for a table, written in the user's voice, so the result is a draft sequence with three steps.

**Task 3: "Replies have come in and I need to deal with them."** Here the founder turns to triage-replies, which sorts new replies by intent. It also drafts answers, and those answers are for the founder to approve.

**Task 4: "Where does everything stand?"** The pipeline component answers this question. It shows who is interested, who is booked and who is won, along with what needs the founder's attention.

In short form: first-customers yields 10 companies with a person to talk to at each, write-sequence yields a 3-step draft, triage-replies yields sorted replies with draft answers, and pipeline yields a status view.